**Q: Our data has a few fields the fraud-detection skill's schema in anthropics/healthcare doesn't cover, and some of its column names don't match our conventions. I can add ours and rename theirs, can't I?**

A: Adding is allowed, but renaming is not. The skill's LOAD-CLAIMS guide makes schema extension additive only. When a payer's data carries a field the detectors could use and `claims-schema.sql` lacks it, for example `place_of_service`, `taxonomy_code` or `drg`, Claude proposes a statement of this form:

```sql
ALTER TABLE … ADD COLUMN …
```

It appends the statement to `claims-schema.sql` with a comment and notes the change in the payer's `mapping.md`. An existing column is never renamed or dropped, because the detectors depend on the names.